**Q: I keep mixing up the first two parts of the research report in Anthropic's initiating-coverage skill. What goes in the overview and what goes in the history?**

The overview describes the company as it stands, and the history tells how it got there. In the Task 1 (Company Research) document of the initiating-coverage skill in Anthropic's financial-services repository, the Company Overview explains in plain English what the company does, then how it makes money, where it operates, and how large it is by revenue, employees and customers.

Company History covers the founding story (who, when, why, where), a timeline of major milestones, strategic pivots or transformations, key acquisitions, and recent developments from the last 1-2 years.